**Worked example: a grade 3 math worksheet**

Suppose a teacher asks for tiered versions of a grade 3 math lesson, and Claude follows the `k12-lesson-differentiation` skill from anthropics/k12-teacher-skills. The Group A worksheet becomes Design pages, meaning fixed US-Letter pages on a Design canvas that the teacher can edit and export as a PDF.

*The page itself.* The skill assumes black-and-white printing and frequent photocopying. The background is therefore plain white (#ffffff) with a print margin. An illustration can be colored, but a task cannot rely on students seeing that color.

*Task 1, a calculation.* Students do their math work in open space, so this task gets no handwriting lines.

*Task 2, a sentence missing one word.* The blank is where a student will write, not a placeholder, and it must be as long as the word that fills it. The guideline is about 2 inches for one word, and longer for younger students.

*Task 3, a sentence missing a phrase.* Here the blank takes the rest of the line.

*Task 4, an explanation in a full sentence.* Although this is math, the answer is a written response, so the regular handwriting-line rules apply. Grade 3 falls within K–5, where full-sentence answers get lines by default, all the same distance apart. On a grade 7 worksheet, the same task would get lines only if the teacher asked, since that condition holds from grade 6 up.

*The handover message.* The skill tells Claude to describe in plain words what it made and where it is, give the links, mention that printing is possible after exporting to PDF, and invite changes. The message stays off the subject of tools and formats.